A logistics firm wants a scheduled job to save each message that Anthropic flags in its dispatch assistant. The current workaround has an admin signing in on her own laptop every morning and running a script by hand.

For an unattended job on Claude Platform, use Workload Identity Federation. The Safety Cases API (beta, part of the Compliance API) reads flagged messages with an access token that has the `flagged_messages:read` scope, and federation is how a workload obtains that token. CLI sign-in is the option for a person's own computer.

In the Claude Console, create a federation rule with the `flagged_messages:read` scope. Match the rule to one exact workload identity, in this case the scheduled job's. Give the rule's service account the admin role, which it also needs. The SDK then gets the token from the federation settings, and that token covers every workspace in the organization.